**I know which Safety Case I'm investigating. How do I see which messages were flagged and which workspace it involves?**

Send `GET /v1/compliance/review/cases/{case_id}` to the Safety Cases API (beta, part of the Compliance API). It reads that one Safety Case. The flagged messages are listed in `transcripts`, each with an `item_id` and a `user_profile_id`, and the workspace is in `workspace_id`. A Safety Case object looks like this:

```json
{
  "type": "compliance_review_case",
  "id": "rvc_01Hq3Zt8KpWv5NcR2yLbXs7D",
  "organization_id": "abcdef01-2345-6789-abcd-ef0123456789",
  "status": { "type": "open" },
  "created_at": "2026-11-23T18:42:07.106255Z",
  "updated_at": "2026-11-23T18:42:07.106255Z",
  "workspace_id": "wrkspc_01AbCdEfGhJkLmNpQrStUvWx",
  "policy_categories": ["cyber"],
  "enforcement_action": null,
  "transcripts": [
    {
      "item_id": "msg_01XFDUDYJgAACzvnptvVoYEL",
      "user_profile_id": null
    }
  ]
}
```

`enforcement_action` can be `null`, as it is here. The object never includes a message's prompt or response; reading the message is a separate request that uses the `item_id`.